Three credentials, three identical failures. A developer at a weather-alert service tried to remove a former admin from the company's Claude Console organization by script, first with a Console Admin API key (`sk-ant-admin...`), then with an access token carrying the `org:admin` scope, then with an organization-scoped personal key. Each request came back as a 400 error.

In a Claude Console organization, the Admin API can generally remove an organization admin when the right credential is used, so checking the credential is a sensible first move. It isn't a guaranteed cure. In a few organizations, this request returns a 400 error with any credential, and further swapping changes nothing.

The script should treat the 400 as an unfinished removal and flag it for a person. Anthropic advises checking that every access-removing request succeeds, because a failed one leaves the access in place.